**Q: Our Claude Code sessions often kick off background jobs that outlast the turn. When a self-hosted runner is retiring, will it hang on until those jobs are done?**

Only for a limited time. In a Claude Code self-hosted environment (public beta on Team and Enterprise plans, off by default), a runner that reaches its `--retire-at` time stops taking work and releases its sessions. If a finished turn left background tasks running, the runner waits up to 60 seconds, then releases the session even if they're still running.

There is a second case. The tasks may have finished while the follow-up turn that reads their results hasn't run yet. The runner then keeps the session until that turn finishes, but it waits no longer than `SELF_HOSTED_RUNNER_BG_RESULT_GRACE_MS` for the turn to start.